**Q: My handler for Zoom Scribe job webhooks parses the JSON first and verifies the signature afterwards. Does the order matter?**

It does. The partner-built Zoom plugin for Claude (GitHub repository anthropics/knowledge-work-plugins) warns about exactly this in its Scribe Transcription Pipeline use case. Among the common failure points, it lists webhook signature verification implemented after JSON parsing instead of on the raw body. Change your handler so the signature check runs on the raw request body. This matters in Zoom AI Services Scribe pipelines that monitor batch jobs through webhook notifications, and the plugin chains its `webhooks` skill as the optional skill for webhook hardening.